`request_counts.processing`, `request_counts.succeeded` and `request_counts.errored` are counters on a batch retrieved from Claude's Message Batches API. The `processing` count suits a progress line during polling. The `succeeded` and `errored` counts suit a summary printed after the batch has ended. The TypeScript below assumes an `Anthropic` client named `client` and a created batch named `messageBatch`.

```typescript
const batch = await client.messages.batches.retrieve(messageBatch.id);
if (batch.processing_status === "ended") {
  console.log(`Succeeded: ${batch.request_counts.succeeded}`);
  console.log(`Errored: ${batch.request_counts.errored}`);
} else {
  console.log(`Processing: ${batch.request_counts.processing}`);
}
```